Pull requests at a ski resort's IT group often contain a new instruction folder for the guest-services bot and the comment "tried it, works." The reviewer cannot tell what was tried.

The folders are Agent Skills for Claude, and the fix is a submission rule: each author hands in an evaluation suite of 3–5 representative queries for each Skill. The suite must cover three kinds of case, namely queries where the Skill should trigger, queries where it should not, and ambiguous edge cases.

For a lesson-booking Skill, a four-query suite might read:

- Should trigger: "Book a beginner snowboard lesson for Saturday."
- Should trigger: "Move my group lesson to the afternoon."
- Should not trigger: "Which lifts are open?"
- Ambiguous: "My daughter has never skied. Where do we start?"

A submission with only the first two queries is incomplete.